**Q: Am I right that the purchase data in Subtotal is something shoppers opt to share themselves, from accounts at stores like Amazon?**

Yes. Subtotal connects brands to verified purchase history that consumers choose to share from their retailer accounts. Amazon, Walmart and Target are the retailers given as examples in the Claude marketplace listing for the plugin Subtotal: For Brands. Two points in that description matter: the history is verified, and the sharing is the consumer's choice. The plugin brings this data into Claude, where a brand can ask questions about the purchases its customers have shared with it.